While reviewing a Claude Code rollout, a security architect at a company on Claude for Enterprise asks whether Anthropic can be set up to keep nothing of what developers type, or of what the model answers, once a reply has arrived.

The feature that addresses this is Zero Data Retention (ZDR). With ZDR, the prompts and model responses generated during Claude Code sessions aren't stored by Anthropic after the response is returned. One exception applies: Anthropic may store them where that is needed to comply with law or to combat misuse. The architect should record that exception in the review, since the guarantee is not absolute.

Availability is limited as well. ZDR is offered to qualified accounts on Claude for Enterprise, so being on the Enterprise plan is a condition, and the account must also qualify.